Phase 1 (Mine) of the `oncall-setup` skill in Anthropic's oncall-kit has Claude collect resolved incidents, only from the places agreed with the human, and cluster them into failure classes. The target is 3–7 classes covering at least 80% of incidents. Everything else goes in an `uncategorized` list rather than being forced into a class. The skill says to name classes by symptom and not by root cause, giving "merge queue stalled" as the right form and "the Redis bug" as the wrong one.